Billing and usage information for Kolena can be reached from Claude through `kolena_get_billing_summary`, which gets a billing summary, and `kolena_list_usage_records`, which lists usage records. Accounts and workspaces are listed by a separate pair, `kolena_list_accounts` and `kolena_list_workspaces`. The four are part of the Kolena connector, the Claude marketplace listing for codifying repeated document reviews into Agents.